For a weather-balloon club's Q&A bot, a volunteer has written a one-line persona and a test greeting, and he wants to know how many tokens the pair adds up to before sending anything to Claude. He isn't sure whether the persona has to be pasted into the user message to be included.

It doesn't. Token counting in the Anthropic Python SDK takes the same inputs as creating a message, so the system prompt goes in the `system` argument and the conversation goes in `messages`:

```python
import anthropic

client = anthropic.Anthropic()

response = client.messages.count_tokens(
    model="claude-opus-5-6",
    system="You are a scientist",
    messages=[{"role": "user", "content": "Hello, Claude"}],
)

print(response.json())
```

On `claude-opus-5-6`, this example shows:

```json
{ "input_tokens": 14 }
```

The `input_tokens` value is the total for the request. It is an estimate, and the created message might use a slightly different number.